For code that can be run and adapted, and that demonstrates from start to finish how something is built with Claude, developers have a library that is open and costs nothing. Anthropic's Applied AI team writes its practical guides and runnable examples along with community contributors, and every entry is a complete build that works. That library is Claude Cookbook.